**Q: A colleague told me HTTP is the only way to pause an agent in self-hosted Claude Managed Agents. True?**

Not always. The SDK and the `ant` CLI lack a pause method, but the console on your server can pause an agent under two conditions: the console shows risk detection, and the agent is neither archived nor already paused.

When both hold, do this:

1. Under **Agents**, open the agent.
2. Check its ID in the URL.
3. Click **Pause agent** and confirm.

Otherwise, use the HTTP request, a `POST` to `/v1/agents/<agent_id>/pause`. A pause ends the sandboxes of the agent's sessions, idle ones included, so make sure that the ID in the URL is the one you intend.